An opt-in gate from stage 1 of the attack-surface-analysis pipeline adds a new option once the user applies it, and that option is a dependency that needs validating. Stage 1 examines only what the default configuration reaches, so the check falls to a later run of the stage that studies interactions among non-default combinations. In the Claude Security plugin for Claude Code, that is stage 3, the Configuration Interaction Audit.